One skill, `zoom-rest-api`, is common to every way that the partner-built Zoom plugin for Claude retrieves a meeting and follows its events. Four of those ways hand off from it to a second skill: HTTP webhooks on the server, WebSockets on the server, SDK events on the client, and real-time media events. Only Reports API polling needs no second skill. These five patterns come from the plugin's use-case guide "Retrieve Meeting Details and Subscribe to Events".